**Finding the versions of a memory that was already deleted (Amazon Bedrock)**

Versions of a memory can outlast the memory. With the Claude API on Amazon Bedrock, every version stays for no less than the version retention period after it was written, unless the whole memory store is deleted. Removing the memory through the beta Delete a Memory endpoint leaves those versions in place. A developer who needs to see them after such a delete can call List Memory Versions, which returns them for as long as they are retained.